**The API behind my MCP server requires signed requests. Is there a worked example of producing the signature headers from a Claude Code plugin?**

Yes, the plugin-dev toolkit's MCP authentication reference includes an HMAC example, `generate-hmac.sh`, for APIs that require request signing:

```bash
#!/bin/bash
# generate-hmac.sh

TIMESTAMP=$(date -Iseconds)
SIGNATURE=$(echo -n "$TIMESTAMP" | openssl dgst -sha256 -hmac "$SECRET_KEY" | cut -d' ' -f2)

cat <<EOF
{
  "X-Timestamp": "$TIMESTAMP",
  "X-Signature": "$SIGNATURE",
  "X-API-Key": "$API_KEY"
}
EOF
```

The script takes the current timestamp, computes an HMAC-SHA256 of it with `SECRET_KEY`, and keeps the second space-separated field of the `openssl` output as the signature. It then prints three JSON headers: `X-Timestamp`, `X-Signature` and `X-API-Key`.